Almost any task can be scored by having someone read Claude's answer next to a reference, known as the golden answer, and decide on a score. That breadth costs a great deal of time and money, and large evals feel it most. For this reason, evals should mostly be designed so that they do not depend on it, when that can be helped. "Building evals", the Claude Cookbook recipe from March 3, 2024, names the method human grading and rates it the most capable of its three grading methods.